**Revoke tokens on clear (MCP Inspector server setting)**

**Revoke tokens on clear** is a per-server setting in the MCP Inspector that controls what happens at the authorization server when OAuth state is cleared in the web client or the TUI. Unless it is off, clearing also revokes the grant there, following RFC 7009, the OAuth token revocation standard. With the setting off, the Inspector clears its stored state and does not revoke the grant.